An empty string in a workspace update can carry meaning: for limits, it says that no such limit applies to the workspace. An empty `previous_value` followed by a filled `current_value` therefore shows a limit being introduced, and the reverse shows one being lifted. In Anthropic's Compliance API (`GET /v1/compliance/activities`), this rule covers the update types in `platform_workspace_updated` activities whose names begin with `max_`, namely `max_members`, `max_oauth_apps`, `max_api_keys` and `max_api_key_age_hours`.